# Scene Maintenance Recipes for Claude's Blender Connector

The Blender connector lets Claude, in Claude Desktop or another Model Context Protocol (MCP) client such as Claude Code, work on the scene open in Blender. Each recipe pairs a common problem with a request.

**Problem: renders take too long.** Ask Claude to report the polygon count of every mesh next to how large that mesh appears in the active camera's final render, sorted by polygon count. Have it flag meshes that are heavy but small on screen. The result shows where the polygon budget goes relative to what is visible.

**Problem: you hesitate to delete or change something.** Name the object or material and ask for everything in the file that uses it, covering objects, node groups and Geometry Nodes setups. Add the question of what would break if it were removed.

**Problem: names no longer describe anything.** Data blocks such as objects, collections and materials can keep default or misleading names from earlier iterations. Claude can rename them so that each name matches what it contains, and it can point out the names that mislead.

**Problem: the same edit is needed in many places.** Describe the change and ask Claude to batch-apply it across the objects.

**Problem: the file carries leftovers.** Ask Claude to clean out unused data.

**Problem: a node or modifier setup is hard to follow.** Ask Claude to read it and explain it.

**Problem: Blender lacks a tool you want.** Claude can write Python that adds new tools to Blender's interface.